**Q: I know Claude can test my local app in Claude Desktop's Browser pane. Can it work with real websites there too, and what keeps that in check?**

It can. In the Code tab's Browser pane, Claude reads and interacts with external pages through the same tools it uses to verify your app, where it takes screenshots, inspects the DOM, clicks elements, and fills forms.

External pages add two safety checks. First, when auto mode is available for the session, auto mode's safety classifiers review Claude's write actions, such as typing. That review runs in every permission mode, although Claude Code v2.1.345 or later can skip it in Bypass permissions mode. Second, a permission card can ask you to approve a new site before Claude uses it.